A network administrator at a shipping broker, Oskar, keeps a shared document of Claude-related settings in the company's network proxy and device management tool. It has columns for current state, accepted risks and open problems, but nobody remembers who last verified each row.

On Claude Enterprise, attestation in the security center handles this job. The security center is the "Security posture" page in Organization settings, and it compares Claude settings with Anthropic's recommended configuration. Some controls sit beyond what it can check, proxy and device management settings among them. For those, attestation offers a single place to record each control's current state, accept risks and flag issues.

Oskar's missing history is covered too, because the security center shows who attested and when. Manually confirmed controls are labeled separately from the results that Claude checks automatically.